**Q: Say an earnings call and a Gartner report give different numbers. Which one is Claude told to trust when following the competitive-analysis skill?**

A: The earnings call. The `competitive-analysis` skill in Anthropic's anthropics/financial-services repository gives Claude a five-level ranking for when sources conflict:

1. 10-Ks and annual reports, which are audited
2. Earnings calls and investor presentations, which carry management commentary
3. Sell-side research, meaning analyst estimates, useful for sizing private companies
4. Industry reports such as McKinsey or Gartner, for market sizing and trends
5. News, for recent developments only and verified against primary sources

An earnings call sits at level 2 and a Gartner report at level 4, and an audited 10-K would outrank both.